**Q: I'm new to all this, and I want video in my app, but I keep seeing two Zoom SDK skills in the Claude plugin. How does it pick between them?**

The choice depends on whether you want Zoom's meetings or a video experience of your own design. The Query Routing Playbook, a reference of the `zoom-general` skill in the partner-built Zoom plugin in Anthropic's knowledge-work-plugins repository, sends requests to embed full Zoom meetings or webinars to `zoom-meeting-sdk`, for meeting runtime integration. Requests to build a custom video session experience go to `zoom-video-sdk`, described as a custom media UX runtime. If routing confidence is low, the playbook offers Claude this question: "Do you need embedded Zoom meetings, or a fully custom video session UI?"